**Git submodules in a Claude Code marketplace repository**

Git submodules in a plugin marketplace repository are fetched selectively by Claude Code v2.1.295 or later. When a user adds the marketplace, Claude Code clones the repository and fetches only the submodules that hold plugin files. The owner of the marketplace controls which submodules those are through the location of each plugin, either in a subdirectory or at the marketplace root.